Claude in Chrome is a browser extension that allows Claude to read, click, and navigate websites for a user. Paired with Claude Desktop on the same user's setup, it adds an option: the user starts a task in the desktop app, and the app handles the work in the browser with no need to switch windows. Both products have to be installed for this option to be available. Team and Enterprise owners can disable it for members of their organization.